**`tools.mcp_toolset.default_config.enabled`: default and removal**

`tools.mcp_toolset.default_config.enabled` is a Boolean in `anthropic_beta_bedrock_agent`, the Anthropic Terraform provider's resource for a Managed Agents agent on Amazon Bedrock. It controls whether an MCP server's tools are enabled by default, and it defaults to true if not specified. Removing the attribute from the configuration keeps the current value. Editing or moving the list entry, however, can reset it.

```terraform
mcp_toolset = {
  mcp_server_name = "example_server"
  default_config  = { enabled = false }
}
```